Amara has written a greeting function for her reception-desk app and needs to connect it to Claude so that it runs without a permission prompt. In the Claude Agent SDK for Python, she puts this custom tool in an in-process SDK MCP server and registers the server in `ClaudeAgentOptions`:

```python
from claude_agent_sdk import tool, create_sdk_mcp_server, ClaudeAgentOptions

@tool("greet", "Greet a user", {"name": str})
async def greet_user(args):
    return {"content": [{"type": "text", "text": f"Hello, {args['name']}!"}]}

server = create_sdk_mcp_server(
    name="my-tools",
    version="1.0.0",
    tools=[greet_user]
)

options = ClaudeAgentOptions(
    mcp_servers={"tools": server},
    allowed_tools=["mcp__tools__greet"]
)
```

The name `mcp__tools__greet` combines the `mcp_servers` key (`tools`) with the tool's name (`greet`), not the server's `name` value `my-tools` or the function name `greet_user`. The `allowed_tools` entry pre-approves the tool so that it runs without a permission prompt, but it does not control tool availability. Amara passes the options to `ClaudeSDKClient(options=options)`, the class that enables custom tools.